Kwame maintains a fitness studio's library of recorded classes on Zoom Events. He wants to see who registered for one of its on-demand video channels, but every report path he tries asks for an event ID, and the channel belongs to a hub. The Zoom Events API has one report addressed by hub, and the partner-built Zoom plugin for Claude lists it among the seven Reports operations:

```
GET /zoom_events/hubs/{hubId}/vod_channels/{channelId}/reports/registrations
```

This is the VOD (video on-demand) channel registration report. It takes a `hubId` and a `channelId` and no `eventId`, unlike the other six reports, which sit under `/zoom_events/events/{eventId}/reports/`. When Kwame searches by operation ID, the spelling to look for is `VodChannelReigistration`, with an extra "i" in the middle of the word.